Imagine checking an export against Anthropic's beta Access Transparency transparency log on Monday and being told one event is not yet covered by a signed checkpoint. A retry is the right response. If a second attempt a day or more later reports that same event uncovered, it has become a verification failure: keep the output and report it to your Anthropic account representative or support, as for exit status `1`. The uncovered result comes from `axt-verify events FILE`, which waits at most one minute and then exits with `3`.